An hour of access was the plan, but a weather-briefing service sometimes receives Claude API tokens that last twenty minutes. Its developer suspects a misconfiguration.

This is how Workload Identity Federation sizes the Anthropic access token that it returns for an identity provider's JWT. The lifetime is the smaller of two values:

- the federation rule's `token_lifetime_seconds`, which defaults to 3,600 seconds
- twice the time remaining on the JWT that was presented

The result never drops below 60 seconds. With the rule at 3,600 seconds, a JWT that has 600 seconds left yields a 1,200-second token. A JWT with 20 seconds left yields a 60-second token.

The second bound keeps an Anthropic token from outliving its upstream identity by more than a small margin. Raising `token_lifetime_seconds` would not lengthen these twenty-minute tokens, but presenting a JWT with more time remaining would.